Midnight Galaxy, a theme in the theme-factory skill of Anthropic's anthropics/skills GitHub repository, specifies two typography settings. Headers are set in FreeSans Bold, and body text is set in FreeSans. Both settings appear under the Typography heading of `skills/theme-factory/themes/midnight-galaxy.md`, between the theme's color palette and its list of best uses.